A Python request for hands-on help with a file has two ingredients: a user message describing the problem and a tool definition that permits file access. Here both go to claude-opus-5-6 through the Messages API:

```python
client = anthropic.Anthropic()

response = client.messages.create(
    model="claude-opus-5-6",
    max_tokens=1024,
    tools=[{"type": "text_editor_20250728",
            "name": "str_replace_based_edit_tool",
            "max_characters": 10000}],
    messages=[{"role": "user",
               "content": "There's a syntax error in my primes.py file. Can you help me fix it?"}],
)
```

The optional `max_characters` value governs truncation of large files and works only with `text_editor_20250728` and later versions. The entry in `tools` is Claude's text editor tool.